The call-prep skill in the Common Room plugin begins by identifying the account and attendees. It requires the company name and treats attendee names as optional. When a `~~calendar` connector is available, the skill has Claude search upcoming meetings with that company to surface attendee names, the meeting time and any notes or agenda, filling gaps the user left. If it finds neither attendees nor a calendar match, Claude asks who from the company will be on the call.